After a long afternoon debugging a billing script, Amara needs the exact error text that came up hours earlier. Her Claude Code conversation has gone through a compaction since then, and she can't see those early messages. She doesn't work in fullscreen, and she has taken to pasting important output into a scratch file just in case.

Claude Code 2.1.361 (January 6, 2027) added a way to read messages from before a compaction outside fullscreen. It takes two key presses:

1. Press ctrl+o to open the transcript.
2. Press `o` in that transcript.

Amara can then read the messages that came before the compaction and find the error text. The `o` key does this inside the ctrl+o transcript, so the transcript has to be open first.